# Briefing: Verifying OAuth and Endpoints for a Zoom App

**Document.** The Zoom Apps SDK 5-Minute Preflight Runbook, from the `zoom-apps-sdk` skill of the partner-built Zoom plugin in anthropics/knowledge-work-plugins.

**What a healthy app shows.** The runbook lists three quick probes. The app loads inside the Zoom client with no blank panel. SDK init succeeds and returns the expected capabilities. The OAuth flow completes, and API calls work with the granted scopes.

**In-Client OAuth.** For the third probe, the runbook asks for three confirmations: the redirect and callback handling is the correct one for the Zoom Apps flow; state/PKCE handling is validated, if the app implements it; and scopes are confirmed, with the app re-authorized after any scope change.

**Endpoint checks.** Three commands test the app's URLs from a terminal:

```bash
# 1) Verify app URL is reachable and returns HTML
curl -sS -i "$ZOOM_APP_URL"

# 2) Verify OAuth callback URL is reachable
curl -sS -i "$ZOOM_APP_CALLBACK_URL"

# 3) Verify backend token/config endpoint returns JSON
curl -sS -i "$ZOOM_APP_BASE_URL/api/config"
```

A pass is HTTP 200/3xx with valid HTML or JSON. Generic 404 or 502 pages are not the expected result.

**When a probe fails.** The runbook's fast decision tree assigns likely causes to each symptom:

| Symptom | Where to look |
|---|---|
| Blank panel | Domain allowlist, HTTPS, CSP headers |
| API unavailable | Wrong running context, or capability not granted |
| OAuth loop or failure | Redirect, state or scope mismatch |

The last row mirrors the three OAuth confirmations above: redirect handling, state handling and scopes.